A crossword publisher's tracker says a clue set is on check number 1, yet the agent has plainly rewritten it already. The developer suspects that a message was lost.

The counter simply starts at zero. The clues are produced as an outcome in Claude Managed Agents (beta), where a grader scores each draft against a rubric. When the grader starts evaluating one iteration loop, the session emits this event:

```json
{
  "type": "span.outcome_evaluation_start",
  "id": "sevt_01def...",
  "outcome_id": "outc_01a...",
  "iteration": 0,
  "processed_at": "2026-03-25T14:01:45Z"
}
```

The `iteration` field is a 0-indexed revision counter. A value of `0` is the first evaluation, and `1` is the re-evaluation after the first revision. The tracker can either label the raw value as revisions so far or add one to show which check is under way.